**Fetching one version of an artifact**

Downloading an artifact's content for compliance purposes through Anthropic's Compliance API requires picking a specific version, because the `/v1/compliance/apps/artifacts` paths take an `artifact_version_id`. The download request is `GET /v1/compliance/apps/artifacts/{artifact_version_id}/content`, named Download artifact content. When only the version's metadata is wanted, with no content body, the request is `GET /v1/compliance/apps/artifacts/{artifact_version_id}`, named Get artifact metadata.